Whether the setup is Anthropic first party or on a third-party platform determines which guide to read about the architecture of Claude for Excel, PowerPoint, and Word. Each case has its own document, with the case named in parentheses at the end of the title. Both are called an Architecture Overview, and Claude Academy references them for Claude Cowork rollout teams.